Step 3 of the month-end-prep skill in Anthropic's Small Business plugin handles processor settlements. For a Zoho Books ledger it goes straight to the CSV match described in `paypal-settlements.md`, which compares the processor's settlement report with the bank statement that the owner uploads. The reason is that the Zoho Books connector has no bank-transaction list, so a payout cannot be found as a ledger line. Claude is told to ask for the statement at the same time as the P&L export.